Two checks come before reading batch output with the Anthropic Python SDK. The first is at the batch level: the Message Batch, meaning the set of requests sent for batch processing, must show a `.processing_status` of `'ended'`. The second is per entry: `entry.result.type` should be `"succeeded"` before the code reads `entry.result.message.content`. The entries themselves come from looping over `client.messages.batches.results(batch_id)`.

```python
from anthropic import Anthropic

client = Anthropic()

outputs = [
    entry.result.message.content
    for entry in client.messages.batches.results("batch_abc123")
    if entry.result.type == "succeeded"
]
```